**Reading org roles in the TS SDK: which methods?**

Use `client.beta.organization.rbacRoles`, a beta resource in the Anthropic TypeScript SDK for RBAC (role-based access control) roles. It has two methods, and both of them read data:

```ts
client.beta.organization.rbacRoles.retrieve(rbacRoleID)
// -> BetaRBACRole

client.beta.organization.rbacRoles.list({ ...params })
// -> BetaRBACRolesPageCursor
```

When you already have a role's ID, `retrieve` fetches that single role with GET /v1/organizations/rbac_roles/{rbac_role_id} and returns a `BetaRBACRole`. It takes only the ID, with no params object. To go through the organization's roles, call `list`, which sends GET /v1/organizations/rbac_roles and returns a `BetaRBACRolesPageCursor`.